**I'm a little nervous about connecting my Printify shop to the Print on Demand Listings for Etsy plugin. As I understand it, my product text isn't overwritten until I say yes. Have I got that right?**

Yes. The marketplace listing for this Claude plugin puts your approval before the save. The work runs in four steps. Claude first reads the product in your Printify shop, then researches keywords, then writes the listing text, meaning the Etsy title, tags and description. The fourth step, saving that text back to the product in Printify, happens only after you approve it. So you see the new wording for a mug or T-shirt before it is written to the product.